**Errors you fix in your own job definition**

Some verification failures come from how the job was set up. Reusing a state file from another origin (each organization's log has its own origin string) is one, and an unreadable state file is another. A mistyped or absent flag belongs here too, as does an environment without `ANTHROPIC_COMPLIANCE_ACCESS_KEY`, or a key refused with `401` or `403` while no checkpoint has yet verified. For the beta Access Transparency transparency log, `axt-verify` groups all of these under exit status `2`.